**I hit pause on a scheduled deployment, but its agent is still busy working. Did my call fail silently?**

The call most likely succeeded. In Claude Managed Agents (beta), pausing a scheduled deployment affects only the future: scheduled triggers are suppressed from that moment onward. A session that an earlier deployment run already started is left alone and continues, which matches what you are seeing.

To confirm the pause took effect, look at the deployment's `paused_reason` field. A pause that you request sets it to `{"type": "manual"}`. The Python SDK call is:

```python
client.beta.deployments.pause(deployment.id)
```

Manual runs through the `run` endpoint also remain possible while the deployment is paused.